`analyze_endpoints` is the tool of the ClinicalTrials.gov connector for Claude that systematically compares endpoints, the outcome measures of trials. It operates in two modes. Single-trial analysis returns all endpoints for one NCT ID, the identifier of a registered trial. Aggregate analysis identifies common endpoint patterns across multiple trials in a therapeutic area. The tool serves protocol design benchmarking and shows which measures are standard in a disease area.